An internal tools team at an airline is building a settings screen where staff pick which capability packages Claude should use. So far the menu comes from a hand-edited file that drifts out of date whenever someone uploads something new.

The packages are Agent Skills, folders of instructions, scripts, and resources, and the Claude API can supply the menu itself. The List Skills endpoint of the Skills API returns both kinds: Anthropic Skills, which are pre-built and available to all users, and custom Skills, which are uploaded and private to the workspace.

To show the two groups on separate tabs, the team can use the endpoint's `source` parameter, which filters results by where the Skills come from. A chosen Skill then goes into the `container` parameter of a Messages API request with its `type` and `skill_id`, alongside the code execution tool in `tools`.